An estimate that adds up only prompts and tool results will come out low for a Claude API agent that reasons between its tool calls. What is missing is the reasoning that Claude already wrote during the turn, which stays in the context and is billed as input on later requests. That reasoning lives in thinking blocks, which the application returns with each tool result. Stripping them to save tokens has a price: dropping all of them loses the reasoning, and dropping only some blocks of a run returns a 400 error.